**Our internal MCP server expects a bearer token. Since we now reach it through an MCP tunnel, can we drop that? I assumed the tunnel logs in for us.**

Keep supplying the token. An MCP tunnel on Claude Platform (research preview) delivers encrypted traffic to your private Model Context Protocol (MCP) server, but it does not authenticate to that server. This holds for Claude Managed Agents and for the Messages API alike. When the upstream server requires OAuth or a bearer token, provide it just as you would for any other MCP server, since that authentication is independent of the tunnel. In the Messages API, use the MCP connector's `authorization_token` option in `mcp_servers`.